`user-profiles`, a subcommand of the Claude API skill bundled with Claude Code, adds code for user profiles, the per-end-customer records whose IDs go on API requests. With your organization and credentials ready, run `claude update`, then run this in Claude Code in the repository that builds your requests:

```text
/claude-api user-profiles
```

Edits begin after you approve its plan, and it asks before sending API requests to test them. Have an engineer review the result. No IDs are sent until you turn on the setting named in its final report.